**Decision guide: can the owner afford this payment run?**

Before asking a business owner to approve a batch of vendor payments, the ap-processor skill in Anthropic's Small Business plugin has Claude consider the cash position. Its Payment Run reference sets out what to say in each case.

**If `cash-flow-snapshot` data is available:** show the balance that will remain after the run, and show whether payroll still clears.

**If `cash-flow-snapshot` data is not available:** say so plainly. Claude is not to imply that the run is affordable when it has no cash data to support that.

**If the run would take the balance below the owner's stated floor:** the floor is the minimum balance that the owner has said they want to keep. Claude is told to raise the shortfall before asking for approval and to offer a trimmed version of the run.

**If a smaller run is offered:** explain what was held back. Presenting the reduced run with no explanation is ruled out, because the owner needs to know that a vendor is waiting.

**In every case, when the question is finally asked:** put the total first. The rule reads "State the total before the question, not after," and the reason given is that the dollar amount is the thing the owner is really deciding. A warning about the floor and the total leaving the account both reach the owner ahead of the request for a yes.